**tres-settings-management**

`tres-settings-management` is a skill in the TRES Finance plugin for Claude Code. The plugin's folder is `tres-finance-plugin` in the GitHub repository anthropics/claude-plugins-community, and the skill's instructions are in `tres-finance-plugin/skills/tres-settings-management/SKILL.md`. With it, users can view and modify two kinds of configuration, Organization Settings and Platform Settings, through the TRES MCP GraphQL API.